**What choices does a Claude Code permission prompt give me? Sometimes I see fewer options than I expect.**

A prompt first shows what Claude is about to do and then lists your options. For a Bash command such as `npm test` in Manual mode, an example prompt asks "Do you want to proceed?" and offers four:

1. Yes
2. Yes, and don't ask again for: npm test *
3. Yes, and switch to auto mode
4. No

The list varies from prompt to prompt. "Yes, and switch to auto mode" doesn't appear on every one. Some prompts, such as those for `watch` or `find -delete`, offer only a one-time approval, which is why you sometimes can't save your choice from the prompt.